`used_usd`, `limit_usd`, and `period` are fields of `rate_limits.spend_limit` in Claude Code's status line JSON. `used_usd` is your estimated spend so far and `limit_usd` is your limit, both in US dollars. `period` names the span the limit covers: `daily`, `weekly`, or `monthly`. The Claude apps gateway computes `used_usd` from token counts, which makes it an estimate and not a billed amount. All three require v2.1.284 or later on both Claude Code and the gateway.

```json
"used_usd": 314.12,
"limit_usd": 500,
"period": "monthly"
```